**Q: I've exported my whole Amazon Ads account and honestly don't know where to start looking. Does the Amazon Ads Optimizer – Automations.app plugin have anything for a general checkup?**

It does. The skill for that job is `amazon-ads-account-audit`, one of 12 Amazon Ads skills in the Amazon Ads Optimizer – Automations.app plugin on the Claude marketplace. As the listing describes it, the skill reviews an Amazon Ads account export and identifies measurable opportunities.

Four areas fall within the review: campaign types, budgets, targeting and retail readiness. The account export you already have is the material that this skill is described as working from.